**Worked example: reviewing one client's bills with NumbersGame Ramp**

Suppose a bookkeeper at an accounting firm is reviewing a client that uses Ramp and keeps its books in Xero. The firm has the NumbersGame Ramp plugin from the Claude marketplace, and the bookkeeper works through three questions that the plugin's listing suggests.

She starts with "What hasn't reached the books yet, and why?" The plugin is described as returning the bills not yet synced to QuickBooks or Xero, each paired with its blocker, meaning the reason it is held up. The four blockers named are missing coding, a pending approval, a vendor not mapped, and entity Bill Pay accounts not set.

Say one bill is blocked by a pending approval. Her next request is "Show me the detail." The plugin can open a bill together with its approval chain. It can also search bills, card transactions, reimbursements and vendors, and list GL (general ledger) accounts and accounting fields.

Her last question is "What looks wrong?" This calls for a problem sweep, which checks for possible duplicates, personal spend, unusual amounts, missing receipts or memos, overdue bills, unapplied vendor credits and stuck reimbursements.

None of these steps alters the client's Ramp account. The plugin is read-only and never creates, approves, pays or changes anything there, so the pending approval cannot be granted through it. Moving bills into the books remains the job of Ramp's own accounting sync.